**Q: My deployed agent needs to read a spec at the start of each session. Sometimes it's a PDF, sometimes markdown notes. How do I attach it?**

Add a `document` block to a `user.message` event in the `initial_events` of `POST /v1/deployments` (Managed Agents beta, Claude API). Its `source` can be `base64` (with `data` and a `media_type` such as "application/pdf"), `text` (with `data` and a `media_type`), `url`, or `file` (with `file_id`). For a `text` source, the `media_type` must be "text/plain".

Two optional fields sit on the block itself: `title`, and `context`, which gives the model additional context about the document.

```json
{
  "type": "document",
  "source": { "type": "text", "media_type": "text/plain", "data": "Spec text here." },
  "title": "Widget spec",
  "context": "Second draft."
}
```